`rtms-samples` holds Zoom's official sample apps for RTMS (Real-Time Media Streams). The partner-built Zoom plugin in Anthropic's `knowledge-work-plugins` repository lists it alongside two other repositories suited to getting started with RTMS. One is `rtms-quickstart-js`, a Node.js quickstart. The other is `rtms-developer-preview-js`, which the list describes as a developer preview hello world. All three are official Zoom repositories found under github.com/zoom.